# Self-test: true or false on Claude structured outputs

Structured outputs on the Claude API comprise JSON outputs (a schema in `output_config.format` that shapes Claude's response) and strict tool use (`strict: true` on a tool). Judge each statement, then read the answer.

**1. A large extraction job must give up its schema to use batch processing.**
False. Structured outputs work with batch processing, which handles requests at scale with a 50 percent discount. They also work with streaming and with token counting, which counts tokens without compiling the schema.

**2. Enabling citations with `output_config.format` produces JSON with citations attached.**
False. The API returns a 400 error. Citations need citation blocks interleaved with text, and strict JSON schema constraints conflict with that layout.

**3. `output_config.format` needs a beta header.**
False. The header `structured-outputs-2025-11-13` belongs to the deprecated API field `output_format`. Sending that field without the header yields a 400 error, and the recommended fix is to move the schema to `output_config.format`.

**4. A streamed strict tool input may show up only at the end of the tool call.**
True. It can arrive all at once at the end of the call, or one parameter at a time, so a client handles both.

**5. Because structured outputs are HIPAA eligible, protected health information (PHI) can go anywhere in the request.**
False. PHI must stay out of the JSON schema: no PHI in property names, `enum` values, `const` values, or `pattern` regular expressions. Schemas are compiled into grammars and cached apart from message content, without the same PHI protections. PHI belongs only in prompts and responses, where HIPAA safeguards apply.